# Permission evaluation in the Claude Agent SDK

An agent built with the Claude Agent SDK acts through tools, and three kinds of control govern that use: permission modes, hooks, and declarative allow/deny rules. Modes and rules describe what may run automatically. The `canUseTool` callback, a function that the application supplies, handles the calls that still need approval.

Each time Claude requests a tool, Claude Code checks the request at six steps in a fixed order:

1. Hooks
2. Deny rules
3. Ask rules
4. Permission mode
5. Allow rules
6. The `canUseTool` callback

A step has three possible outcomes: it decides the call, it sends the call to `canUseTool`, or it passes the call on.

The fourth step applies the active mode. In `acceptEdits` mode, Claude Code approves a defined set of file operations. In `default` and `dontAsk` modes, the call continues to the allow rules. In `plan` mode, some calls reach the callback, and others can go to auto mode's classifier instead.

The fifth step compares the call with `allow` rules, which come from `allowed_tools` and from settings.json. A match approves most calls, although exceptions exist. Some calls need no rule at all and are approved at this same step. A file read inside the working directories is one example, and a read-only Bash command is another.

A request that is still unresolved arrives at the sixth step, where `canUseTool` makes the decision. The `dontAsk` mode skips this step and denies the tool, though an installed mod, which a plugin can contain, can still approve some such calls.